**Why a user got no copied memory and won't get a retry**

In an organization where Anthropic has enabled memory migration to Claude Enterprise, one user can end up with no memory copied from the cloud provider setup of Claude Desktop, called Claude (third-party). Enabling the relevant setting after the fact doesn't help, because Claude won't repeat the copy for that person. One cause is a setting that was off in Claude (third-party) at the moment of the copy: **Use memory in sessions**, in **Settings > Your Claude**.